`updated_at` in a `BetaClaudeCodeRBACGroupManagedSettings` object gives the RFC 3339 time of the latest change to either of two things: the RBAC Group's Claude Code managed settings, or the group's position in the order of groups. That position changes whenever the number of groups ahead of it changes. The object is returned by the Claude API's Get RBAC Group Claude Code Managed Settings endpoint, which is in beta and available to Claude Enterprise organizations only.